Legora, a company that builds AI-powered legal technology, uses Claude throughout its platform. Anthropic's customer story names three things that Claude powers there: assistant tools, document review and intelligent workflows. The story also says that, with Claude, Legora offers flexible agentic workflows (workflows carried out by AI agents) across its entire legal platform.